After a backend update, a frontend developer opens the Zoom chat demo app and sees "not found" responses in the network tab. She needs to know which addresses are current and what to do about the stale ones.

The Team Chat runbook of the partner-built Zoom plugin, in the anthropics/knowledge-work-plugins repository, includes a check of app routes and the reverse proxy. For the demo app it covers, the current pages are `/team-chat/user-demo` and `/team-chat/bot-demo`, and the API path `/team-chat/api/*` should resolve.

If the browser calls the old routes, `/api/channel/*`, and gets 404, the runbook gives two fixes: update the frontend, or keep compatibility routes. She looks at the paths of the failing requests, and on finding that they start with `/api/channel/`, she picks one of those two options.